Some questions about agentic work in Claude Enterprise call for request-level detail: which model handled a request in a Claude Cowork session, how many tokens it used, how long it took, and what it is estimated to have cost. An admin who wants those four values for every Cowork request, delivered into the organization's existing observability tools, gets them by streaming Cowork events through OpenTelemetry.